**Can agents built on Claude Managed Agents remember anything between sessions, or do they start from scratch every time?**

They can remember. Anthropic announced built-in memory for Claude Managed Agents and released it in public beta on the Claude Platform. Its purpose is to let agents learn from every session, so that what an agent picks up in one session can carry into later ones. Because the memory comes built in, it is part of Managed Agents itself. The memories are stored as files, which developers can export and manage through the API. The release status at announcement was public beta.